An application still calling the Haiku model whose ID ends in `20240307` was given a deadline on February 19, 2026. Anthropic's deprecation announcement of that date set retirement for April 20, 2026 and recommended moving to Claude Haiku 4.5. The full ID was `claude-3-haiku-20240307`, and the model it identifies is Claude Haiku 3.